An outbound request from a Claude Managed Agents sandbox has two places where a stored secret can replace its placeholder: the headers and the body. A developer using vaults, the beta feature that stores an end user's third-party credentials, can switch each place on or off per credential. On an `environment_variable` credential, the switches are the boolean fields `header` and `body`. Both belong to an optional object that is a sibling of `networking` within `auth`, and that object is called `injection_location`.